The `morning-plant-pulse` skill in Anthropic's Claude for Manufacturing plugin gives Claude three reply rules, all drawn from the plugin's `shared/replies.md`. A record handed to another skill is saved and summarised, never pasted as raw YAML. Memory blocks are written where the plant's memory lives. The name on an approval is asked for and is never taken from the account.